Moving a Claude connector from the lazy-authentication example server to a real token issuer includes a cleanup step. The example, an Express server in TypeScript that defers OAuth until a protected tool is called, plays two roles: MCP server and authorization server. After the `authorization_servers` field in its protected resource metadata names your real issuer, the second role belongs to that issuer. What should be removed from the example at that point are its stub `/authorize` and `/token` handlers.